The clinical-trial-protocol skill, in Anthropic's GitHub repository anthropics/healthcare, defines an unanticipated problem involving risks to participants or others in protocol Section 8.4, per OHRP/FDA. It is any incident, experience or outcome that meets all three criteria. It must be unexpected, meaning not described in nature, severity or frequency in the protocol, consent form, investigator brochure or device labeling. It must be related or possibly related to participation in the research. It must also suggest that the research places participants or others at greater risk of harm than previously known or recognized.